**Q: Can I call my Claude skill "Brand Guidelines v2" and keep it in a folder named acme_stuff?**

No on both counts. In a custom skill's `SKILL.md`, the `name` field of the YAML frontmatter (the metadata block at the top) accepts lowercase letters, numbers, and hyphens only, with a maximum of 64 characters. Capitals, spaces, and underscores are out, so "Brand Guidelines v2" would need to become something like `brand-guidelines-v2`.

The value also has to be identical to the skill's directory name. A skill with this line:

```markdown
name: brand-guidelines
```

lives in a folder called `brand-guidelines/`. Rename `acme_stuff` to whatever valid `name` you settle on.